# Message threads in the Anthropic TypeScript SDK

A message thread is a beta feature of the Anthropic TypeScript SDK that keeps a conversation on the server. Because the history lives there, each request carries only the new messages instead of the whole conversation.

A thread is created with `client.beta.messages.thread(...)`. The method accepts the same params that `create()` accepts, and creating the thread makes no request: nothing is sent until the first turn. Each turn is then a call to `thread.send()`.

```ts
const thread = client.beta.messages.thread({
  model: 'claude-sonnet-5-6',
  max_tokens: 1024,
  system: 'You are a support agent for Acme.',
});

const first = await thread.send({ role: 'user', content: "My order #4821 hasn't arrived." });
const second = await thread.send({ role: 'user', content: "It's been two weeks." });
```

The second call passes only its own message. For conversations that use tools, `thread.toolRunner()` runs the tool loop over the same thread.

A thread can also continue a reply that stopped. This requires `resumption` to be enabled along with the `resumption-2026-10-08` beta. Under those conditions, calling `thread.send()` with no messages resumes a reply that has a resumption token. When it was `thread.toolRunner()` that stopped at that point, call `thread.toolRunner()` again instead.

The thread does not copy the objects it is given. An edit made later to one of those objects can reach later requests, and that includes automatic resumes. An application that serves several people should therefore give every user a separate thread built from separate objects.